Fallback credit applies when a refused Claude request is retried on another model: redeeming it stops a cached conversation from being billed as a second cache write. Who redeems it depends on the retry method. With client-side fallback, the beta middleware in the Claude SDKs, redemption happens without developer code. An app that calls the Claude API over HTTP, or that needs custom retry logic, writes the retry itself and uses fallback credit there.